A small team has built an add-on to the Model Context Protocol (MCP) and hopes to see it labeled Stable. Their lead assumes that an add-on gets a lighter review than a core feature and that one approval finishes the job. Both assumptions are wrong.

A protocol extension is proposed through an Extensions Track SEP. A SEP, or Specification Enhancement Proposal, is the design document that specifies an MCP feature or process and explains its rationale. The Extensions Track type receives the same review and acceptance as a Standards Track SEP, the type used for new protocol features.

Reaching Stable takes two proposals. When the first Extensions Track SEP is accepted, the extension moves to Beta. A second one moves it to Stable, so the team should plan for both.